A computational chemist has a long list of candidate binders to score and is tempted to launch a separate cluster job for each of them. The Binder Gauntlet cluster rules, in Anthropic's anthropics/life-sciences repository, direct the Claude Code session to submit one job per tool per batch of candidates, never one per candidate. The reason is cost: loading a model costs more than scoring one more complex, so per-candidate jobs would spend their time loading. Parallelism has a ceiling that she sets herself. Several jobs run at once only up to the GPU quota she states, and on Kubernetes jobs beyond the quota sit `Pending` while their deadline counts down. Long steps run in the background, and meanwhile the session reads earlier results and keeps the report current.